A trial with more than one primary endpoint needs either a named multiplicity adjustment method or a hierarchical order of testing, according to the clinical-trial-protocol skill in Anthropic's anthropics/healthcare repository; otherwise its general approach leaves the primary endpoint unadjusted. The primary result is also re-examined by repeating the analysis in the per-protocol population, on complete cases, with other ways of handling missing data, and without adjustment. The skill lists these four as the sensitivity analyses for the primary efficacy endpoint.